**We left `summary` out of our hillclimb `state.json` entirely. Which variant does the report call the winner?**

The last one in the `variants` array. In the `hillclimb/v2` schema, `summary.best_variant` holds the id of the winning variant, and when that field is missing the final entry is assumed to have won. Position also decides the baseline: whichever variant comes first is treated as the baseline. With the fragment below and no `best_variant`, `baseline` is the reference and `v2` is taken as the winner.

```json
{ "variants": [{ "id": "baseline" }, { "id": "v1" }, { "id": "v2" }] }
```

If `v1` actually did best, name it by adding `"summary": { "best_variant": "v1" }` at the top level.